**How to set up PlaceCall and get a first call placed**

PlaceCall is a Claude marketplace plugin that phones US businesses with an AI caller. These steps run from connecting it to approving a call.

1. **Connect the plugin.** Sign in with Google or with an email address. There is no separate registration step, because a PlaceCall account is created automatically, and it comes with free credits.

2. **Know what draws on the account.** Both phone calls and place suggestions use prepaid credits from the PlaceCall account. Asking for suggested businesses spends credits just as placing a call does.

3. **Get candidates if you have no business in mind.** PlaceCall can suggest businesses to call for your request. Each suggestion arrives with a phone number and a ready-to-use brief for the call.

4. **Review the number and the brief, then confirm.** According to PlaceCall's listing, no call is placed without you confirming that specific number and brief. Receiving a suggestion does not start a call; the call waits for your confirmation.

The plugin exposes five tools, named as follows:

- `answer_question`
- `get_call_result`
- `place_call`
- `prepare_call`
- `suggest_places`